A reviewer opens a pull request titled "finish half-done answers" for a grain-price briefing service. The service uses web search and code execution on the Claude API, and the reviewer wants to know what a correct fix contains.

The half-done answers carry `stop_reason: "pause_turn"`, which the API returns when it pauses its server-side tool loop on a long-running turn. The fix should do four things:

1. Append the paused response, unchanged, to `messages` as an `assistant` message.
2. Include the same tools as the earlier request.
3. Send back the `container` ID if the response has one, as it does with the code execution tool. Otherwise the request runs in a new container and earlier files are lost.
4. Check `stop_reason` again, because a continued turn can pause too. Repeat until a different stop reason arrives, with a cap on continuations as in any retry loop.